**Finding out who changed a trusted identity provider**

Nadia has just taken over as administrator of her university department's Anthropic organization. She finds a trusted identity provider she does not recognize, and her predecessor's spreadsheet of changes has no entry for it.

The Claude API's `FederationIssuer` object, the record of an OIDC issuer trusted for workload identity federation, keeps these details itself. `created_at` gives the time the issuer was created and `updated_at` the time it was last updated, both as date-times.

Three fields identify the actor behind each step: `created_by_actor_id` for creation, `updated_by_actor_id` for the last update and `archived_by_actor_id` for archiving. Each holds a tagged ID beginning with `user_` or `svac_`, or null. Nadia reads `created_by_actor_id` to see who added the issuer. Because `updated_by_actor_id` names only the actor of the last update, it tells her about the most recent change alone.